**Stripe connector for Claude: questions and answers**

*I was browsing the Claude marketplace and spotted Stripe in there. I'm new to all this, so what is that listing actually for, and can I use it with Claude?*

Yes, you can. The Stripe connector appears in the Claude marketplace with the description "Payment processing and financial infrastructure tools", and its listing carries an "Add to Claude" link that opens in a new tab. The connector is built around Stripe's Model Context Protocol (MCP) server, which defines tools that AI agents can call. Through those tools an agent can work with the Stripe API and look things up in Stripe's knowledge base.

*Stripe's MCP server only searches docs, right? No access to the actual API?*

That is mistaken, because the server does both jobs. According to the Stripe listing in the Claude marketplace, the Stripe Model Context Protocol (MCP) server defines a set of tools that AI agents can use for two purposes. One is interacting with the Stripe API. The other is searching Stripe's knowledge base, which includes documentation and support articles. The tool names reflect both sides: search_stripe_documentation sits in the same list as stripe_api_read and stripe_api_write.

*I've wired up plenty of integrations before, and I like to see the full surface area first. A colleague told me the Stripe connector for Claude has 11 tools. Is that count right, and what are they called?*

Your colleague has the number right. The Stripe connector's listing in the Claude marketplace names 11 tools, which Stripe's Model Context Protocol (MCP) server defines for AI agents to use. In the order given, they are:

- stripe_implementation_planner
- send_stripe_mcp_feedback
- search_stripe_documentation
- stripe_api_search
- stripe_api_details
- stripe_api_read
- stripe_api_write
- get_balance_summary
- stripe_analytics
- list_available_accounts_or_orgs
- manage_stripe_accounts

*Which tools in the Stripe MCP server start with stripe_api_?*

Four of them do: stripe_api_search, stripe_api_details, stripe_api_read and stripe_api_write. They belong to the 11 tools shown on the Stripe connector's page in the Claude marketplace, all defined by the Stripe Model Context Protocol (MCP) server for AI agents. Two other names begin with stripe_ but lack the api part, namely stripe_implementation_planner and stripe_analytics, so they fall outside the group. The remaining five start with other words, as get_balance_summary and manage_stripe_accounts do.